For choosing or upgrading a model, the commerce-evals skill in the commerce-builder Claude Code plugin (anthropics/commerce-agents) prescribes running everything in the eval suite. The occasion concerns the model fields of commerce-architecture. A topline score does not decide it. The decision comes from placing the two failure sets, the lists of cases that failed, side by side and comparing them.